**Hooks turned off by a value in the wrong form**

A quoted string such as `"true"` looks like a Boolean but isn't one, and in Claude Code that mistake can still switch off hooks and block command-sourced plugins. The value at fault is `disableAllHooks`, sent by whichever app launched Claude Code. Two messages point to it: `sent a non-Boolean disableAllHooks` and `Not a Boolean, but it can still turn off hooks and block command-sourced plugins`. Ask that app's developer to send an unquoted `true` or `false`.

```json
"disableAllHooks": true
```